**Q: Claude posted a refusal instead of answering in a channel shared between two Slack workspaces. Could I have spotted this in Slack beforehand?**

No. Every workspace where Claude Tag runs is connected to a Claude organization, the account a company sets up for Claude. When a channel is shared across workspaces connected to different Claude organizations, Claude won't reply there and posts a refusal message instead. Slack doesn't show how a workspace is connected, so the refusal itself is your signal. To get an answer, ask in a channel that belongs to one workspace, or send Claude a DM.